**We're building an admin console for Claude Managed Agents and want a "force approve" button for calls the server denied under `auto`. How do we wire it?**

That button can't be built. When the server denies a tool call under the `auto` permission policy, the client has no way to reverse the decision.

The event you would use, `user.tool_confirmation`, is accepted only for tool-use events whose `evaluated_permission` field (the outcome of the permission check) is `"ask"`. Sending one for any other event returns a 400, and calls denied under `auto` fall into that group because their value is `"deny"`.

Show approve and reject controls only on calls marked `"ask"`. For a tool where your admins must make the decision, set its policy to `always_ask`.